**Q: Any safety concern with installing a skill for Claude that I found somewhere online?**

Yes, and Anthropic flags it directly. Agent Skills are folders that can include scripts as well as instructions and resources, and Anthropic warns that the feature gives Claude access to execute code. That ability is part of what makes Skills powerful, but Anthropic says it also means being mindful about which skills you use.

Its advice is to stick to trusted sources to keep your data safe. Before adding a skill you came across online, consider whether you trust where it came from.